**Why can't I find today's dollar figure in the legacy reports? We're a Console organization on the Claude API.**

No legacy report carries today's dollars. For same-day cost, read `/analytics/cost`, and wait until its `data_refreshed_at` value covers both sides of your before/after comparison.

Tokens are a different matter. A Console organization can make a same-day token comparison from `usage_report/messages`, using hourly buckets for both the before side and the after side. Whichever you read, take both sides from the same API with the same bucket width, and keep both ends of each range on bucket boundaries.